Android, iOS, macOS and Unity clients of the Zoom Video SDK each request a token from a backend before joining a session. To have all four follow one backend token contract and one validation sequence, the partner-built Zoom plugin for Claude includes a shared definition in its video-sdk skill. That reference file, kept in Anthropic's knowledge-work-plugins GitHub repository, is titled the Video SDK Token Contract Test Spec.